**Running several statements in one Snowflake SQL API call**

Sending `;`-separated statements in a single Snowflake SQL API v2 request requires telling Snowflake how many to expect. The count, or `"0"` for any, goes in the session parameter `MULTI_STATEMENT_COUNT`, which otherwise stays at `"1"`.

```json
"parameters": { "MULTI_STATEMENT_COUNT": "0" }
```

According to the snowflake-api skill in Anthropic's claude-tag-plugins repository, results are then collected per statement. The `200`/`202` reply lists child handles in `statementHandles[]`, and those are what a client polls and fetches separately. The parent `statementHandle` reports only the status of each child and returns no data.